**Our admin just linked GitHub to our Slack channel. Besides bug fixes, what does that let Claude do?**

With GitHub connected, Claude Tag (Claude in Slack) supports a use case called "Work with GitHub". It serves engineers and also anyone else who has questions about a repository. Claude answers repository questions right in the Slack thread, it watches pull requests for you, and it turns chores that were postponed into draft pull requests. If a teammate mentions a cleanup that keeps getting pushed back, for example, you can ask `@Claude` to turn it into a draft PR. GitHub is the only connection that this use case needs.